Silent failures in a Zoom Video SDK app can come from calling stream APIs before `join()`. To avoid them, the calls must run in a fixed sequence: `createClient()` comes first, `init()` follows, then `join()`, then `getMediaStream()`, and `startAudio()` / `startVideo()` come last. Both the sequence and the warning are stated in the lifecycle check of the Video SDK runbook that ships with the partner-built Zoom plugin for Claude in Anthropic's `knowledge-work-plugins` repository.